A below-level science scaffold needs a bridge, and the prior grade band's conceptual model supplies it: students might apply that band's model of energy transfer to explain the new phenomenon, instead of getting an easier investigation. Claude locates the model through the Performance Expectation's DCI (disciplinary core idea) code, since NGSS (Next Generation Science Standards) progressions revisit one core idea with increasing sophistication at K–2, 3–5, 6–8 and 9–12. The Three-Dimensional Map names it as the prerequisite, typically a within- or adjacent-grade-band dependency and not a cascading cross-grade chain. The method comes from the `k12-lesson-differentiation` science reference in anthropics/k12-teacher-skills.